**Q: I blocked the Slack connector on every custom role in our Claude Enterprise org, so nobody should see it now. Yet an Admin and a few regular Users still do. Why?**

Blocking it on custom roles doesn't reach those people. Connector permissions apply only to members whose role is set to "Custom." Members with the built-in User, Admin, or Owner roles see every connector enabled for your organization, subject to the organization-wide tool policies for each connector.

Owners and Admins always see every connector so they can configure it, regardless of any role's connector permissions. For the regular Users, set their role to "Custom" so their groups' custom roles govern access. The organization-wide tool policy is set under Organization settings > Connectors.